A freelance developer, Sam, supports a client's agent that is pinned to a particular Claude model. The client wants the agent to carry on with other tasks during long data analyses, and Sam first needs to know whether the pinned model allows that.

The feature in question is async tools, which let an application tell Claude that a tool result is coming later so that Claude can move on to other work. When Anthropic launched async tools on December 9, 2026, they were available on Claude Opus 4.8 and newer models. Sam's check is therefore a comparison of versions. If the client runs Claude Opus 4.8 or a newer model, the model requirement is met. An older model falls outside the availability that Anthropic announced at launch.